A section list and a time window are two elements that strengthen an account brief prompt in Claude Cowork. Listing the sections (what they do, what's changed, where we fit, three openers) hands Claude the page structure up front, so the result is not a generic company profile. A window such as "in the last quarter" pushes the research toward recent filings, hires and news, which ties the call openers to a live trigger rather than evergreen facts.